A data analyst charts how many colleagues answered this month's questionnaire about Claude and gets 43 entries from a team of 41. He had also hoped to see what people wrote.

He is counting `claude_survey_response_submitted` activities in the Compliance API activity feed:

```
GET /v1/compliance/activities?activity_types[]=claude_survey_response_submitted
```

This activity is recorded when a member submits a response to an in-app survey run by their organization, and two of its properties account for what he sees. A retried submission can produce more than one record for the same response, so the number of records can exceed the number of responses. The record also omits the response content, so it shows that someone answered but not what they said. For the answers themselves, an organization admin can download the survey's responses as a CSV file.